# Worked example: reading three maintenance messages from Claude Code

Priya maintains Claude Code on her workstation. Over one week she meets three kinds of message about the installation and its files.

**Monday: an update does not land.** Claude Code shows a line of this form:

```text
Release verification failed for Claude Code <version> (<reason>). The update was not installed.
```

The placeholders carry the version and the reason. An update that fails release verification is never installed, so Priya knows she does not have the named version yet. Later she sees `Auto-update failed · Run claude doctor`, the message for a failed auto-update, and runs the command it names:

```bash
claude doctor
```

**Wednesday: a settings file is too big.** A script had been appending entries to her settings file, and Claude Code now prints `Error: Settings file exceeds the 2MiB limit`. The cap on a settings file is 2 MiB. She removes the generated entries until the file is back under that size.

**Friday: the configuration comes from a backup.** Claude Code is able to fall back on a backup copy of its configuration, and it has two ways of saying so. `Restored <path> from <backup>` means that the file at that path was restored. `Claude Code couldn't restore <path>, so this run uses a backup` means that restoring failed and the current run relies on a backup instead. Priya gets the first message and notes which backup it names. The variable connected with this behavior is `CLAUDE_CODE_RESTORE_CONFIG_FROM_BACKUP`.